**`delete_session()` in a loop over `list_sessions()`**

`delete_session()` acts on one session ID, so clearing a whole project directory means calling it for every entry that `list_sessions()` returns. Forked sessions appear in that list too and are removed with the rest. The pattern uses the Python Claude Agent SDK, `claude-agent-sdk` v0.1.51 or later.

```python
from claude_agent_sdk import delete_session, list_sessions

for s in list_sessions(directory=DIR):
    delete_session(s.session_id, directory=DIR)
```

`DIR` is the project directory. Every call is a hard delete that removes the transcript file. For user-facing UIs, hiding sessions with a tag is usually the safer default.